**Customer-billed requests after a revocation**

Once an app ends a customer's connection, for instance through the revocation endpoint of Claude Platform OAuth (currently beta), two things change. The tokens issued for that connection no longer work, although an access token from a connection approved under the deprecated `org:billing_attribution` scope might last until its expiry. And the Claude API turns away requests that would bill that customer, reporting the error `user_profile_billing_not_authorized`.